**Q: I assumed the Claude API would fall back to charging us if a batch request couldn't be billed to the customer. Instead I see `errored` in the results. Who paid for that request?**

Nobody did. There is no fallback to your account. With Linked billing (the beta feature that lets a customer's own Claude organization pay for usage in your app), Message Batches can't bill a customer. A batch request that is marked for the customer to pay is refused. Its result is `errored` with an `invalid_request_error`, and neither your organization nor the customer's is billed for it.

To get that work done in a batch, send the request again as one that you pay for, with `bill_to` set to `self` or without `billing_policy`.